**How to set up Claude on Apple Watch**

Claude for Apple Watch, announced by Anthropic in its changelog, lets you talk with Claude from your wrist. Setup begins on the iPhone.

1. Update the Claude app on your iPhone. This comes first, before you do anything on the watch.
2. Keep the iPhone nearby and open Claude on the watch.
3. If you look for Claude on the watch and it isn't there, open the Watch app on your iPhone and install Claude from it.

With Claude open on the watch, you can start a new voice conversation or approve actions. Anthropic's own illustration is asking what to make for dinner while you walk.

Two iPhone apps appear in these steps, and they play different parts. The Claude app is the one you update at the start. The Watch app is the one you turn to when Claude hasn't shown up on the watch, and it is where you install Claude in that case.

People on an Enterprise plan should check one more thing before working through the steps. On Enterprise, Claude for Apple Watch was off by default at launch, and an owner can turn it on.